**`ask` rules in the Claude Agent SDK**

`ask` rules are permission rules defined in settings.json. Claude Code checks them third when Claude requests a tool in the Claude Agent SDK, after deny rules and before the permission mode is applied. When an ask rule applies to a call, the call falls through to the application's `canUseTool` callback for confirmation. This remains true in `bypassPermissions` mode.